**I assumed a proxy container needs root and a service account token. How locked down can the Claude Code self-hosted Agent Proxy pod be?**

In the example Kubernetes Deployment it has neither. The pod runs as non-root, with user, group and `fsGroup` all set to 10001, which matches the `agent-proxy` user created in the example image. It uses the `RuntimeDefault` seccomp profile, forbids privilege escalation, drops every capability, mounts no service account token, and turns off service links:

```yaml
spec:
  automountServiceAccountToken: false
  enableServiceLinks: false
  securityContext:
    runAsNonRoot: true
    runAsUser: 10001
    runAsGroup: 10001
    fsGroup: 10001
    seccompProfile:
      type: RuntimeDefault
  containers:
    - name: agent-proxy
      securityContext:
        allowPrivilegeEscalation: false
        capabilities:
          drop: [ALL]
```

The image needs an account entry for the proxy's user ID, or the `doctor` command fails its login check.